**Q: I'm generating little write-ups for the entities in my knowledge graph. What shape should I ask Claude to return so I can store them?**

The Claude Cookbook guide "Knowledge graph construction with Claude" (published March 23, 2026) defines the profile in Python as two Pydantic models, one nested inside the other:

```python
from pydantic import BaseModel

class TimeRange(BaseModel):
    start: str  # YYYY or YYYY-MM, or "unknown"
    end: str    # YYYY or YYYY-MM, or "ongoing"

class EntityProfile(BaseModel):
    summary: str
    key_facts: list[str]
    time_range: TimeRange
```

An `EntityProfile` holds a prose summary, a list of key facts, and a time range. Both ends of `TimeRange` are plain strings, so they can carry a year, a year and month, or a word: "unknown" for `start` and "ongoing" for `end`. The format rules appear only as comments in the class, so the guide's prompt to Claude also states them.